Late in a migration, the lone operator of a ski-rental booking site needs to unhook one Claude workspace from the company's Google Cloud bucket and hook up another. His earlier terminal commands needed no special flags, so he assumes these won't either.

They do. He is attaching and detaching customer-owned storage, the Enterprise Frontier Safeguards (EFS) beta feature that holds a workspace's Sealed Safety Data in your own bucket. Both operations are workspace requests that set `inference_data_privacy`, and the `ant` CLI leaves the EFS beta header off such requests. Each attach or detach command needs this added:

```bash
--beta efs-2026-10-01
```

The earlier commands were External Storage requests, which act on Anthropic's record of the bucket. On those, `ant` sends `anthropic-beta: efs-2026-10-01` automatically, which explains why no flag was needed before.